**Halfway through our Claude latency experiments, money is running short. Tempted to dip into the amount saved for the last verification run. Bad idea?**

Yes, cut the plan first. A measured latency search on a Claude API workload ends with a final re-run, which produces the numbers reported. Its reserve covers one fresh full pass over the eval, plus two rounds of removing each kept change once (the step that shows each change's share). The other stages are trimmed before that reserve is.

A budget that can't reach a final re-run at all is a different case. Say so at the start, and report directions with rough sizes: which findings are solid, which are hints, and what it would cost to settle each.